Claude Code can replicate a paper on an investment firm's internal data, in a workflow described by Anthropic's guide "The AI Investment Firm". Quantitative researchers give it the paper as a PDF. It reconstructs the methodology against internal data and tries to reproduce the result. It then runs out-of-sample and robustness checks and writes a verdict, with the code ready for review.